**The percentage in spend alerts**

Spend alerts in Claude for government, meaning the banner in the organization admin portal and the email to Owners and Primary Owners, say what percentage of credits is left, not counting credits that expired. This figure is included for an organization that can see its billing account balance. Seeing the balance requires using self-managed seat tiers and either managing the billing account or being the only organization on it.